**Finding where a Claude Tag workspace setting comes from**

*When I list our Slack workspaces I can see the settings, but how do I know which level each value came from?*

Read `sources`. In the beta Claude API method List Slack Workspaces (`GET /v1/organizations/claude_tag/slack_workspaces`), each workspace has a `sources` object whose six keys match those of `settings`: `enabled`, `environment_id`, `guest_policy`, `instructions`, `model` and `reply_mode`. Each names the settings level that supplies the value. This is an excerpt of the example response:

```json
{
  "model": {
    "slack_channel_id": "slack_channel_id",
    "type": "slack_channel"
  },
  "instructions": [
    {
      "slack_channel_id": "slack_channel_id",
      "type": "slack_channel"
    }
  ]
}
```

The shapes differ: `sources.instructions` is an array, listing every level that contributes text, while each of the other five is one source object or null.